Model lists for programmatic tool calling (Claude calling your tools from code in a code execution container) vary by platform in just one family: Claude Mythos. The Claude API, Claude Platform on AWS, Claude Models on Google Cloud (Anthropic managed), and Microsoft Foundry (hosted on Anthropic) all list the same 15 other models in the Messages API. Those are three Fable models, seven Opus models, four Sonnet models, and one Haiku model.